A warehouse inventory bot passes stock adjustments to a database function that breaks when a quantity is missing or has the wrong type. The old code, on Claude Opus 5, forced a tool call and locked its arguments to the schema. The team is moving to Claude Fable 5.2 and fears losing that safety.

Schema validity survives the move. In the Claude API, `strict: true` on a tool keeps its arguments schema-valid when `stop_reason` is `tool_use`, and this works with `tool_choice` `{"type": "auto"}`, where Claude decides whether to call a tool.

The forcing half does not carry over. Combining `tool_choice` `any` with `strict: true` applies only on models that support forced tool use, and Claude Fable 5.2 rejects `any` with a 400. The bot should keep `strict: true`, use `auto`, request the tool in the prompt, retry when no call is made, and run the function only when `stop_reason` is `tool_use`.